A stopwatch around each call tells the builder of a project-status bot that some answers are slow. It can't tell her whether Claude was generating text or a connected tool was lagging, because both happen on Anthropic's side of the request.

OpenTelemetry tracing from the Claude API breaks that time down. A span is one step in a trace. For a Messages API request that creates a message, the API emits a span and nests more beneath it. Every model request gets an `anthropic.model_request` span. Every use of a server tool or an MCP connector tool that the API runs gets a tool span, for example `anthropic.tool_use web_search` for web search.

With API tracing set up, she compares the timing of those child spans to locate the delay. One message request can contain several model requests, with tool spans between them.